# Troubleshooting a Migrated Agent on the Claude Agent SDK (Python)

**The cache counters are hard to find.**
They are in the `usage` dictionary of `ResultMessage`, which `receive_response()` guarantees to be the last event. With `client` as an open `ClaudeSDKClient` that has been sent a query:

```python
messages = [m async for m in client.receive_response()]
usage = messages[-1].usage or {}
reads = usage.get('cache_read_input_tokens', 0)
```

The other keys are `cache_creation_input_tokens` and `input_tokens`.

**The first measured run already shows cache reads.**
Earlier calls with the same `ClaudeAgentOptions` can warm the prompt cache. The Claude Cookbook notebook "Migrating from the OpenAI Agents SDK" (March 9, 2026) showed this: its first run read 66,272 cached tokens, and a repeat of the query in a new `ClaudeSDKClient` context read 95,025. `input_tokens` was 4 both times.

**Cache creation never reaches zero.**
In that notebook, `cache_creation_input_tokens` dropped from 38,728 to 659 on the repeat. The tool-calling loop makes several API requests per query and each extends the cached prefix, so the value shrinks without vanishing.

**The triage agent continues after the specialist finishes.**
This is by design. An OpenAI Agents SDK handoff ends the first agent's role, whereas a Claude orchestrator delegates through the `Agent` tool, receives the results and keeps control.

**It is unclear which tools the orchestrator should allow.**
List `"Agent"` together with the MCP tools. Below, `approver` and `escalator` are `AgentDefinition` subagents, `policy_server` is an MCP server with a `check_policy` tool, and `CLAUDE_MODEL` holds the model name.

```python
triage_options = ClaudeAgentOptions(
    model=CLAUDE_MODEL,
    system_prompt="Route each expense to the appropriate subagent. Delegate to approver if under limit, escalator if over.",
    mcp_servers={"expense": policy_server},
    allowed_tools=["Agent", "mcp__expense__check_policy"],
    agents={"approver": approver, "escalator": escalator},
    setting_sources=[],
    permission_mode="default",
)
```